Kwame's onboarding tool runs a setup script that prints several status lines while Claude Code launches in the background. His console shows none of them during launch, and he suspects that they are lost.

They are being held. In the TypeScript Agent SDK, `startup()` spawns the subprocess early and keeps whatever it emits before the initialize handshake completes. For a `SessionStart` or `Setup` hook, that includes the `hook_started` message and one `hook_progress` message: only the newest, which carries all of the hook's output so far.

The held messages arrive once Kwame calls `.query()` on the `WarmQuery` handle that `startup()` gave him and iterates the result:

```typescript
const warm = await startup();
for await (const message of warm.query("Hello")) {
  console.log(message);
}
```

He gets one cumulative progress message per hook for that early period, not one for each update.